Rafael produces a morning radio show and relies on an agent that prepares talking points. It was listed to start at six sharp, but it began slightly after, and he wants to know whether the schedule slipped.

The documentation for the `anthropic_beta_deployment` data source in the Anthropic Terraform provider (public beta) describes this behavior. A deployment is a configured instance of an agent, and `schedule.cron.upcoming_runs_at` lists the timestamps of its upcoming cron occurrences. Each scheduled fire is offset by a small per-schedule jitter, a slight shift in timing, so a run actually starts at or shortly after its listed time. A start just past six is therefore expected. Rafael should treat each listed timestamp as the earliest start, and he can read `schedule.cron.last_run_at` to see when the most recent scheduled run actually started.